Kenji, a student building a C# game for a class, added a plugin to Claude Code for help with his language and assumed he was finished. A classmate asks whether he also set up the server that goes with it, and he isn't sure what she means.

She is right that a second piece is needed. The C# LSP plugin for Claude Code is powered by the csharp-ls language server, which has to be installed in addition to the plugin. Either of two commands does it. One is:

```
dotnet tool install --global csharp-ls
```

The other is:

```
brew install csharp-ls
```

Kenji needs only one of them. He should also check his .NET SDK version, because C# LSP requires .NET SDK 6.0 or later.